Middleware support for Managed Agents in the Anthropic SDK is in beta and applies to all models. It is offered on three platforms: the Claude API, Claude Platform on AWS and Claude Models on Google Cloud (Anthropic managed). Middleware, the hook that runs your code before a request is sent and after its response arrives, acts on the calls your SDK client makes to the Managed Agents API. The model calls that the agent makes inside its own loop are invisible to it.